**The Issuer URL field and the token audience**

**Issuer URL** is the Claude Tag console field where you enter your authorization server's issuer identifier, for example `https://auth.example.com`. That value becomes the audience of the identity tokens Claude sends to the server. It must be an HTTPS URL on the same host as the token endpoint. With the field empty, the audience is the token endpoint address as the console stores it: host lowercased, a bare trailing slash dropped, and everything else kept as entered.